A consultancy gives each client engagement its own set of Claude access in Slack, and Karen Mendoza's automation creates one per engagement. One morning the creation call came back with HTTP 400, although the request body was identical in shape to hundreds that had worked.

The organization had hit a ceiling. In the beta Claude Tag API, each such set is a Bundle, a named collection of connectors, Plugins, repositories, credentials and domains for a Slack channel or workspace. Create Bundle (`POST /v1/organizations/claude_tag/bundles`) returns 400 once an organization already holds 400 or more Bundles, and the response's `error.details.error_code` is `bundle_limit_exceeded`. Karen can confirm the cause by reading that code. Bundles for finished engagements can be removed, though deletion is available only in claude.ai and not through the API.